**Q: A Claude cURL example has `ant auth print-credentials` inside the auth header. I just have an API key. What do I swap?**

That sample is written for CLI sign-in, so it sends this header:

```
Authorization: Bearer $(ant auth print-credentials --access-token)
```

To use a Developer API key, the secret you create in the Claude Console, set the `ANTHROPIC_API_KEY` environment variable to the key and rewrite the header as:

```
Authorization: Bearer $ANTHROPIC_API_KEY
```

Check the key's scope too. When it is scoped to the organization instead of to one workspace, a Claude API sample also has to name a workspace in the `anthropic-workspace-id` header.